**Carrying approvals across overnight rebuilds**

An overnight run rebuilds a plant's consolidated dataset, so the same key-matching fixes would be proposed again each night unless earlier approvals were remembered. The Claude for Manufacturing plugin solves this by having its `data-consolidate` skill record each approved rule along with both spellings, the person who said yes and the date, and say in the reply that it was saved. Later runs apply those recorded rules and no others. The record is kept in the profile under the heading `### Approved normalizations`.